**Allow for all scheduled runs**

**Allow for all scheduled runs** is the choice to make when a scheduled task asks to use a tool after Claude Desktop has migrated from a cloud provider to Claude Enterprise. A separate permission matters earlier, at sign-in to the Claude Enterprise organization. If macOS asks for access to Documents at that point, the user allows it so that scheduled tasks can migrate.